`no_searchable_history` is the `recurrence` value that the claude-for-manufacturing NCR (nonconformance report) contract assigns when prior NCRs exist but there are no CAPA (corrective and preventive action) records to judge. In that case `prior_ncrs_found` is above zero, and the NCR states both facts. The contract's sample wording is: "4 prior NCRs on this part; no CAPA records, so whether a fix held cannot be judged."